**Which Anthropic products restrict an agent's outbound destinations**

Limiting an agent's outbound traffic to approved destinations, a control called egress allowlisting, is meant to leave an attacker nowhere to send data after a prompt injection. Anthropic's guide "Zero risk isn't the job: a CISO's guide to agentic AI" names two products that have it. One is Claude Managed Agents. The other is Claude Cowork, whose remote sessions send everything leaving the sandbox through a mandatory proxy; the sandbox has no way to reconfigure or get around that proxy, and it can reach allowlisted destinations only.